Staying on the older beta header was not a lasting way to avoid the revised memory list behavior in Claude Managed Agents, because `managed-agents-2026-04-01` was set to take on that same behavior on July 22, 2026. Adding the new value beside the old one fails too, since memory store endpoints answer the pair with a `400` error. The substitute for the old header on those endpoints, introduced July 2, 2026, was `agent-memory-2026-07-22`.